**Tool-level `icons` for MCP Apps**

An `icons` list on a tool gives an individual MCP App its own icon in Claude. It is added to the tool that opens the app, in the server's `tools/list` result. Claude uses the tool's icon before the server's icon in `serverInfo`, so the tool-level declaration takes priority when both exist. Listing the server's tools confirms that the field is present. Version 1 of the TypeScript SDK (`@modelcontextprotocol/sdk`) doesn't send this field through `registerTool` or `registerAppTool`.